**Decision guide: update the agent or update the session?**

Claude Managed Agents (beta, `anthropic-beta: managed-agents-2026-04-01`) separates an *agent*, the saved configuration, from a *session*, which is created from an agent. Each has its own update call, and both calls use `POST`.

**One session needs different tools or MCP servers.** Use UpdateSession, `POST /v1/sessions/{session_id}`, with `agent.tools` or `agent.mcp_servers`. The result is an override local to that session, and it requires the session to be `idle`.

**One session needs a new label or spending cap.** UpdateSession handles this too: besides the tool fields, it covers `metadata`, `title` and `budget`.

**One session needs different vaults.** Neither update call helps. UpdateSession rejects `vault_ids`, which can be given only at creation, so start a new session with `POST /v1/sessions`.

**The saved configuration itself is wrong.** Use UpdateAgent, `POST /v1/agents/{agent_id}`. One more choice follows, about the optional `version` field:

- Send `version`, with a value of at least 1, when a teammate or another process might edit the same agent. This is optimistic concurrency, and a mismatch comes back as 409 instead of overwriting the other edit.
- Omit `version` when your write should apply regardless of what came before. The update is then unconditional, and whichever write arrives last wins.

`GET /v1/agents/{agent_id}` (GetAgent) shows the agent's details, and `GET /v1/agents/{agent_id}/versions` (ListAgentVersions) lists its versions.